# Worked Example: A Calculator Agent with LlamaIndex and Claude

Suppose an agent has to evaluate 20+(2*4) by calling tools. The Claude Cookbook's "ReAct agent" notebook (March 2024) solves this in Python with a LlamaIndex ReAct agent, an agent that alternates between reasoning and calling tools.

Each tool starts as an ordinary function with type hints and a docstring. `FunctionTool.from_defaults` wraps it so the agent can call it.

```python
from llama_index.llms.anthropic import Anthropic
from llama_index.core.agent import ReActAgent
from llama_index.core.tools import FunctionTool

llm = Anthropic(model="claude-opus-5-5")

def multiply(a: int, b: int) -> int:
    """Multiply two integers and returns the result integer"""
    return a * b

def add(a: int, b: int) -> int:
    """Add two integers and returns the result integer"""
    return a + b

add_tool = FunctionTool.from_defaults(fn=add)
multiply_tool = FunctionTool.from_defaults(fn=multiply)

agent = ReActAgent.from_tools([multiply_tool, add_tool], llm=llm, verbose=True)
response = agent.chat("What is 20+(2*4)? Calculate step by step ")
```

The notebook sets its LLM to Claude Opus 5.5, and the trace it shows has two tool rounds. A round consists of a Thought, an Action naming the tool, an Action Input holding the tool's kwargs, and an Observation containing what the tool returned.

| Round | Action | Action Input | Observation |
|---|---|---|---|
| 1 | `multiply` | a=2, b=4 | 8 |
| 2 | `add` | a=20, b=8 | 28 |

The product from round 1 became the `b` argument of round 2. After the second Observation the agent wrote "Thought: I can answer without using any more tools." and gave 28 as its Answer, with the steps listed. That final text is available as `response.response`.